Trace and span are the two basic terms in OpenTelemetry, the vendor-neutral standard used for tracing by the Claude API and the Anthropic SDK. A trace is the complete record of a single request as it passes through a system. A span is smaller: it is one step inside that trace, for example a model request or a tool use. Most observability platforms support OpenTelemetry.